An organization-scoped Developer API key, whether personal or service account, works in the workspaces where its owner's role allows API use. Because several workspaces are possible, each Claude API request must name one in the `anthropic-workspace-id` header:

```http
POST /v1/messages
Authorization: Bearer YOUR_API_KEY
anthropic-workspace-id: YOUR_WORKSPACE_ID
anthropic-version: 2026-10-21
content-type: application/json
```

Admin API requests refuse that header. By contrast, a workspace-scoped key works only in its one workspace, and it also stops working if the owner loses access to the workspace or the workspace is archived.